**Could I compute a file checksum from what's in a prompt frame?**

*Plan: hash each upload my Inference hooks server sees and compare it to a list.*

A prompt frame can't support that, because it never holds raw file bytes. In Inference hooks (Claude Enterprise only), an `attachment` block describes the file with `file_name`, `media_type`, and `size_bytes`, plus `text` when text content is available. Tool output is handled the same way: a `tool_result` block replaces binary parts such as images with placeholder markers.

The file frame is the only frame that can hold a file's bytes. It has top-level `type` `"file"` and is sent to your AI security server for a file that a file check covers, before the file is stored, in organizations that have **Check files** on.